**Telling Claude where to send the issuer**

Claude learns where to deliver a customer's trusted issuer URL from the token response that the connector's authorization server sends during express admin setup. The address must use `https` and share an origin with one of three things: the MCP server, the token endpoint, or the issuer. A refresh token must be left out of that response. In Enterprise Managed Auth, which Claude's Team and Enterprise plans provide, the field holding the address is `ema_setup_endpoint`:

```json
"ema_setup_endpoint": "https://auth.example.com/ema/trusted-issuer"
```